`POST /v1/organizations/webhooks` adds a URL where Anthropic sends events about your organization, up to a maximum of 32 such endpoints per organization. A request that would take the organization past 32 organization webhook endpoints returns a `400`. The feature is in beta on the Claude API. When counting existing endpoints, note that a list returns up to 20 by default, and setting `limit` returns up to 100.